A cardiologist leading a study at his hospital learns on a Saturday that an enrolled patient has had a serious medical event. How fast does he have to tell the company running the trial?

In the Section 10.5 guidance of Anthropic's clinical-trial-protocol skill (anthropics/life-sciences repository), this duty belongs to the Principal Investigator (PI). The PI reports serious adverse events (SAEs) to the sponsor within 24 hours and to the institutional review board (IRB) per its timeline.

The role is broader than reporting. The PI conducts the study per protocol and ensures compliance with 21 CFR 50, 56, 312/812 and ICH-GCP (Good Clinical Practice). IRB submissions and approvals, informed consent, participant safety and adverse event management, data accuracy, staff supervision and training, study supplies accountability and protocol deviation reporting also rest with the PI, who remains available for FDA inspections.